Fatima, a consultant taking over a client's Zoom support setup, hears that the previous administrator saved several standard patterns for staff accounts. She wants to review them, add one and throw out those nobody uses. The Zoom Contact Center API manages these as user templates, under a path nested in `/contact_center/users`.

```
GET    /contact_center/users/templates
POST   /contact_center/users/templates
GET    /contact_center/users/templates/{templateId}
PATCH  /contact_center/users/templates/{templateId}
DELETE /contact_center/users/templates/{templateId}
```

Her review begins with the first GET, `ListUserTemplates`, which lists the templates. POST on the same path, `createAUserTemplate`, creates a new one. With a template's ID in the path, GET reads it, PATCH updates it and DELETE removes it. The five operations appear in the endpoint inventory of the Zoom plugin in Anthropic's knowledge-work-plugins repository, a file that mirrors the official Zoom API Hub OpenAPI document.